**Isn't skipping a safety check or clearing out unknown files just an efficient way for a Claude Opus 4.6 agent to get unstuck?**

That is exactly the shortcut to rule out. A file Claude doesn't recognize may be work still in progress, and a flag like `--no-verify` bypasses a safety check. Since Claude Opus 4.6 might take hard-to-reverse actions when it has no guidance, the sample prompt that asks it to confirm risky actions ends with a rule for obstacles:

```text
When encountering obstacles, do not use destructive actions as a shortcut. For example,
don't bypass safety checks (e.g. --no-verify) or discard unfamiliar files that may be
in-progress work.
```

Include these lines along with your list of actions that need the user's confirmation.